Tomás manages developer tooling at an engineering consultancy. He has just stored Claude Code rules for a new "Interns" group, but an intern who is also in the "Backend" group still gets the Backend rules.

This follows from `rbac_group_order`, the ordered list of RBAC Groups used by the Claude Code Managed Settings API. When `POST /v1/organizations/claude_code/managed_settings/rbac_groups/{rbac_group_id}` creates settings for a group, they join the end of that order. Members who also belong to an earlier group keep the earlier group's settings until the new group is moved up. Tomás therefore has to move Interns above Backend.

Replacing settings that already exist works differently: they keep their place, so later edits to Interns will not push it back down. The API is in beta, available to Claude Enterprise organizations only, and every request needs `anthropic-beta: ce-claude-code-managed-settings-2026-10-06`.